**The reply to my tool results opens with a `web_search_tool_result` whose call was in the previous response. Should I merge the two assistant messages when I save the history?**

Leave them apart. What you saw is expected: after a `tool_use` response that mixed a client tool with a waiting server tool, the Claude API adds your results to Claude's unfinished turn, runs the server tool, and continues. For a server tool that Claude called directly, the next response's `content` starts with that tool's result block.

On later requests, `messages` should hold three separate entries in this order:

1. The first response.
2. Your `tool_result` message.
3. The next response.

With Resumable Messages (beta) enabled, use that feature's steps for `tool_use` responses instead.